Esc in Claude Code's fullscreen mode stopped clearing mouse text selections in version 2.1.234 (August 17, 2026). Pressing the key still interrupted or dismissed as usual, but text selected with the mouse stayed highlighted afterward. That release also added the `selection:clear` keybinding action, which lets a key be bound to clear an in-app text selection.